Intuit said, in a testimonial in Anthropic's article "Building commerce agents with Claude," that it is creating a "financial system of intelligence." It described doing so by combining frontier AI reasoning, including Claude, with its proprietary data, capabilities, intelligence and human expertise. Working with partners like Anthropic, Intuit said it is building highly personalized experiences that give customers a clear understanding of what is shifting in their business and why.